`display`, `thinking.type` and `budget_tokens` are all thinking settings on the Claude API, but they don't have the same effect on the prompt cache. A new `display` value keeps tools, system prompt and messages cached. Setting any value explicitly to its default is equally harmless. A change to `thinking.type` or `budget_tokens` misses the cache for messages, and for tools and system prompt it can miss as well, depending on the model.